# How to Fetch Environments, Including Archived Ones, with `anthropic_beta_environments`

These steps use the Anthropic Terraform provider, which is public beta software, to read a list of environments.

**Step 1: Install the provider.** Run `terraform init` in a configuration that uses `source = "anthropics/anthropic"`. Terraform installs the provider from the Terraform Registry. That address is the only official one.

**Step 2: Declare the data source.** The data source is called `anthropic_beta_environments`. Nothing in its schema is mandatory. You may set `include_archived` (a Boolean), `max_items` (a Number) or `betas` (a List of String), or none of them.

**Step 3: Ask for archived environments.** Set `include_archived`, the argument that includes archived environments in the response.

**Step 4: Cap the result if you want to.** The `max_items` argument is the maximum number of items to fetch. Leaving it unset fetches all items, and so does setting it to 0.

```hcl
data "anthropic_beta_environments" "with_archived" {
  include_archived = true
  max_items        = 50
}
```

This block requests archived environments too and fetches at most 50 items.

**Step 5: Read the results.** The environments arrive in the read-only list attribute `items`. To tell archived entries from the others, check `archived_at` on each one. It holds an RFC 3339 timestamp string for when the environment was archived, and it is null for an environment that is not archived. The `created_at` and `updated_at` attributes use the same RFC 3339 string format and record when the environment was created and last updated.